**I'm new to Terraform data sources. After `anthropic_beta_claude_tag_bundle_targets` runs, where do the results end up and what's in them?**

They end up in `items`, a read-only attribute list, which means the Anthropic Terraform provider (`anthropics/anthropic`, public beta) fills it in and you don't set it. Each entry describes one Bundle Target, an attachment of the Bundle to a Slack channel or Slack workspace, using five String attributes. `created_at` is the time the Bundle was attached. `id` is the Bundle Target's identifier. `slack_channel_id` and `slack_workspace_id` identify the Slack channel and the Slack workspace the Bundle is attached to. `type` is "slack_channel" or "slack_workspace".